**Q: Does Canopy send its change history to some outside logging service? Also curious how I'd get my data in or out.**

It doesn't: the Canopy build plan in Anthropic's archived riv2025-long-horizon-coding-agent-demo repository states "No external logging (local only)". Activity logging tracks all changes to issues, with types such as created, updated, commented and status changed, and shows them in the issue detail's activity tab and in an activity feed on the dashboard. For data portability, the plan specifies exporting one project or all data to JSON, importing a project from JSON, and importing from CSV in a basic format. An option to clear all data is included as well.